Returning from a week off, a developer of a brewery's tasting-notes writer needs to reconstruct what a colleague's tuning rounds did. Chat history is long, and he would rather read files.

`/claude-api hillclimb`, the flow in which Claude improves an app against a fixed eval, keeps each round's files in a `vN/` directory, and they follow the order of the round:

- **Before the launch:** the change is applied and `vN/change.*` is written.
- **During the run:** `vN/progress.txt` mirrors the runner's progress line, which the eval scaffold prints every 30 seconds.
- **After the run:** `vN/results.jsonl` is checked for N×R rows (cases times repetitions), and `vN/summary.json` is checked for existence.

A round with too few rows is unfinished, and re-launching the same runner command completes it.